"Why can I resend 214 plugins but not 215?" asks a developer at a dental-clinic scheduling company. Her tool reads the plugin list behind Claude's Slack setup, appends one entry and writes the list back, and only the append fails.

She has hit a limit in the Claude Tag API, a beta available only to Claude Enterprise organizations. When an update to a Bundle's `plugin_ids` adds a plugin, meaning one the Bundle doesn't already hold, the request can carry at most 200 distinct IDs. More than that returns `400` with `plugin_limit_exceeded`. A list above 200 is still accepted when it goes back unchanged or shortened.

To add her plugin, she must send 200 distinct IDs or fewer, counting the new one. Every plugin left out is removed from the Bundle, and removed plugins can't always be added back.